**One parser for primary and subagent previews**

A team writing types for live preview data in a multiagent Claude Managed Agents session (beta) needs a single set of definitions. Each thread streams separately, yet the announcement of an upcoming event (`event_start`) and the incremental text (`event_delta`) are structured identically on thread streams and on the session-level stream. Opting in is uniform too: request `agent.message`, `agent.thinking`, or both, repeating the same `event_deltas[]` query parameter once per type.